**Topic files in Claude Code auto memory**

A topic file holds a single memory in Claude Code's auto memory, the notes Claude saves across sessions. One example is `~/.claude/projects/<project>/memory/user_role.md`. Claude saves each memory in a topic file of its own, chooses the filename itself, and lists the file in the `MEMORY.md` index. Topic files are read on demand: Claude opens one when a related task comes up.